Firmware for an airport information display reads Claude's streamed replies directly off the connection. The developer hands every line to a JSON parser, and the lines that start with `event:` or `data:` all fail.

Those lines are the server-sent event (SSE) format that the Claude Messages API uses when a request sets `"stream": true`. An event has two parts: an `event:` line that gives its named type, and a `data:` line that holds the JSON associated with it.

```sse
event: content_block_stop
data: {"type": "content_block_stop", "index": 0}
```

The display's reader should take the name after `event:` to decide what to do, and parse as JSON only the text that follows `data:`. In this example the name says that a content block has finished, and the JSON identifies it as the block at index 0.